The file `reference/examples/pl-narrative.md` belongs to the month-end-prep skill of Anthropic's Small Business plugin, which is published in the GitHub repository anthropics/knowledge-work-plugins. It is a worked example of a P&L (profit-and-loss) narrative. The sample business is Cascade Candle Co., a small direct-to-consumer candle maker that sells mainly through Shopify and occasionally at local markets. Using its March 2024 figures, the example shows how a monthly profit-and-loss summary written for an owner should read.